**Test sign-in** is the Claude Console control for testing signing in with Claude, a beta option, on an MCP connector. First, the developer deploys the changes to the authorization server that the connector's listing uses. Then they open the app from **OAuth apps**, go to its **Settings** tab, find the connector under **Connectors** and click **Test sign-in**, which tests with the **How do you want to sign in?** dialog box. While the app is in testing, the login page's Claude button should appear only to test users.